**Q: I figured Claude keeps the `ema_issuer:manage` token so it can update our trusted issuer later. Do I need to plan for long-lived setup tokens?**

No. Claude uses the setup access token once and doesn't store it. In express admin setup for Enterprise Managed Auth (available on Claude Team and Enterprise plans), the token serves a single call: the `PUT` that delivers the trusted issuer URL to the `ema_setup_endpoint` named in your token response. Your authorization server should return no refresh token with it.

The token is also separate from ordinary sign-in. Your connector's server should refuse the `ema_issuer:manage` scope in an ordinary sign-in, and it should refuse an ordinary sign-in's token at the setup endpoint.